A retired couple planning their first trip abroad in years open a flight search and face page after page of results. They cannot tell which ones matter and give up for the evening.

LetsFG, a plugin listed in the Claude marketplace, narrows the result to a short list. In its own words it hands over "three picks instead of three hundred". The three are the best overall, the most convenient and the cheapest, and each comes with the reason it was chosen. The picks follow LetsFG's earlier steps of searching airlines, checking airports, pricing the whole trip and reviewing each flight's history. The couple can read three explanations and decide whether price or convenience matters more to them.